A Claude API key sometimes slips into a commit without anyone noticing, and accidental exposure in public code repositories is among the most frequent ways keys leak. Teams can catch such mistakes, along with other sensitive information that ends up in code, by examining their source control repositories on a regular basis. Making that check a standing part of development is known as secret scanning.